Before handing a transit-timetable app's code to an agent, its developer has four questions: which repository, where the files land, how access is authorized and which branch is used.

Each maps to a field of the Claude Managed Agents `github_repository` resource, an entry in the `resources` list of `client.beta.sessions.create` in the Python SDK. `url` identifies the repository. `mount_path` is where it is placed, for example `/workspace/repo`. `authorization_token` carries the GitHub token, read from an environment variable instead of being typed into the code. `checkout` selects the branch and is an object rather than a bare name:

```python
import os

repo = {
    "type": "github_repository",
    "url": "https://github.com/owner/repo",
    "mount_path": "/workspace/repo",
    "authorization_token": os.environ["GITHUB_TOKEN"],
    "checkout": {"type": "branch", "name": "main"},
}
```

Passing `resources=[repo]` when creating the session attaches the codebase, and changing `name` inside `checkout` picks a different branch.